An hour of reading the package's XML comments has left a film festival's developer with no code at all. She is building a screening-guide assistant on the Anthropic C# SDK and wanted the exact type name for a Claude feature before typing anything.

Writing first is the better route. Begin with the minimal `Program.cs`, which compiles as-is, and add the feature's fields to it:

```csharp
using System;
using Anthropic;
using Anthropic.Models.Messages;

AnthropicClient client = new();

var message = await client.Messages.Create(new MessageCreateParams
{
    Model = "claude-opus-5-6",
    MaxTokens = 1024,
    Messages = [ new UserMessageParam { Content = "Summarize tonight's lineup." } ],
    // feature-specific fields go here
});

Console.WriteLine(message);
```

Unknown names can follow the SDK's pattern: tool definitions are `Tool*` in `Anthropic.Models.Messages` and `BetaTool*` in `Anthropic.Models.Beta.Messages`. A wrong member name produces `error CS1061: 'X' does not contain a definition for 'Y'` within seconds. Fixing from that output beats reflection or XML-doc inspection.